**I saved the agent ID from my first call and put it in the next prompt. I assumed back-to-back `query()` calls share a conversation. Is the ID alone enough?**

It isn't enough, because the calls don't share a session. Each `query()` call in the Claude Agent SDK starts a new session by default, and you must resume the same session to access a subagent's transcript. Capture `session_id` from the messages of the first query and pass it through the `resume` option of the second. In TypeScript, with `agents` holding your subagent definitions and `sessionId` the captured value, the options look like this:

```typescript
options: { allowedTools: ["Read", "Grep", "Glob", "Agent"], agents, resume: sessionId }
```

Python uses `resume=session_id` in `ClaudeAgentOptions`. Keep the agent ID in the prompt as well.